**Q: I've been building dashboards on the beta Analytics API for a while and expected one generic metrics object for skills, whatever app they ran in. Is that how it works?**

It isn't. The beta Analytics API defines separate objects by surface, each describing a single skill on a given day:

- `BetaAnalyticsSkillChatMetrics` holds Claude.ai activity metrics.
- `BetaAnalyticsSkillClaudeCodeMetrics` holds Claude Code activity metrics.
- `BetaAnalyticsSkillCoworkMetrics` holds Cowork activity metrics.
- `BetaAnalyticsSkillOfficeMetrics` holds Office Agent activity metrics, broken out by Office product.

The Office Agent object is the only one of the four described with a further breakdown, splitting the skill's daily activity across individual Office products.